When an AI assistant reads or changes data in an OpenText delivery product, the user's existing workspace permissions are meant to govern each action it takes. The Claude marketplace entry that makes this claim attributes it to the way the connection authenticates, which is through either OAuth 2.1 or API access keys. The entry belongs to OpenText SDP, the official Model Context Protocol (MCP) server for OpenText delivery products.